An agent built in Rust on the Claude API needs a plan for two jobs: running the tool-use loop and giving Claude access to an MCP server's tools. The developer codes the loop by hand. For MCP there is a choice between using the MCP connector and declaring the server's tools as the application's own. This work falls to the developer because the `anthropic` crate, in beta, has no tool runner and no MCP helpers. It lacks refusal fallback middleware as well.